**Authorization Servers that issue refresh tokens only on request**

Certain Authorization Servers withhold refresh tokens unless the client asks for one by name in its scopes. That behavior shows up both in full OpenID Connect (OIDC) implementations and in servers that only borrow the OIDC convention. The scope they wait for is `offline_access`. To keep Model Context Protocol (MCP) clients compatible with these deployments, SEP-2207 (OIDC-Flavored Refresh Token Guidance, created 2026-02-04) permits that scope as an alternative way of signaling that a refresh token is wanted. The server still decides under its own policies.